**Q: I matched two bills with the TRES Finance plugin in Claude Code. For one I was asked to choose a deposit account, and for the other I wasn't. Why would that be?**

The `tres-invoice-bill-matching` skill gives Claude a resolution order for the deposit account, the ERP general ledger (GL) account that a match posts against. Claude first reads the account already set on the record: `erpBills.results[].depositAccount.id` for a bill or `erpInvoices.results[].depositAccount.id` for an invoice. If that value is non-null, it becomes the `depositAccountId` without a prompt and the account is only mentioned in the summary. If it is null, Claude is told to run this query:

```graphql
integrationAccount(integration: <erpId>, first: 100)
```

It then shows the ASSET-type accounts (cash, wallet and crypto GL accounts) as a numbered list and captures the `integrationAccount.id` you choose.